Claude Opus 4.8 might obey restrictive code-review instructions more faithfully than earlier models did. Given a prompt containing "only report high-severity issues," "be conservative," or "don't nitpick," it may examine the code just as thoroughly, identify the bugs, and then leave out findings it judges to be below the stated bar. Lower-severity bugs are especially affected. Precision, the fraction of reported findings that are real, typically rises. Measured recall, the fraction of real bugs reported, can fall even though the underlying bug-finding ability has improved.